# Decision guide: surveys, feature flags and telemetry in Claude Code

Claude Code has separate controls for its "How is Claude doing?" session quality surveys, for feature-flag fetching and for telemetry. Pick by the outcome you want.

| Goal | Use |
| --- | --- |
| No surveys at all | `CLAUDE_CODE_DISABLE_FEEDBACK_SURVEY` set to `1` |
| Surveys at a chosen sample rate | The `feedbackSurveyRate` setting |
| No feature-flag fetching on v2.1.319 or later | `CLAUDE_CODE_DISABLE_FEATURE_FLAGS` set to `1` |
| No feature-flag fetching on v2.1.124 through v2.1.318 | `DISABLE_GROWTHBOOK` |

**Do you already set a broader variable?** The surveys are also off whenever `DISABLE_TELEMETRY`, `DO_NOT_TRACK` or `CLAUDE_CODE_DISABLE_NONESSENTIAL_TRAFFIC` is set. In that case the survey variable adds nothing, with one exception: `CLAUDE_CODE_ENABLE_FEEDBACK_SURVEY_FOR_OTEL` opts back in to surveys that those three variables would otherwise disable.

**Do you use Remote Control?** Then leave feature-flag fetching on. With `CLAUDE_CODE_DISABLE_FEATURE_FLAGS` set, Remote Control is unavailable, and so are the other features that need flag fetching.

**Are you trying to stop telemetry?** Turning off feature flags does not do that. Telemetry event logging stays on until `DISABLE_TELEMETRY` is also set.

**Do your machines run different versions?** `DISABLE_GROWTHBOOK` is the older name for `CLAUDE_CODE_DISABLE_FEATURE_FLAGS`. It still works, and versions v2.1.124 through v2.1.318 read no other name. A team with one machine on v2.1.300 and another on v2.1.320 can cover both with the older name.

To turn off only the surveys for every launch, put the variable in `~/.claude/settings.json`:

```json
{
  "env": {
    "CLAUDE_CODE_DISABLE_FEEDBACK_SURVEY": "1"
  }
}
```